**Q: We already have several workspaces on Claude Platform on AWS. Can I reuse one for Enterprise Frontier Safeguards and sort out the region afterward?**

Create a new workspace for Enterprise Frontier Safeguards (EFS, in beta), even though you have others already. Decide on the region before you create it, because a workspace's **AWS region** can't be changed later.

Anthropic recommends `us-east-2` for that setting, since it avoids network transfer costs. This is a recommendation only, and EFS doesn't require it. Keep it distinct from the region of your Amazon S3 bucket, for which Anthropic recommends `us-east-1`.